**Comparables quality checks in initiating-coverage Task 3**

In the anthropics/financial-services repository, the initiating-coverage skill's Task 3 (Valuation Analysis) includes a checklist for comparables, the peer companies used to value the target. It calls for 5-10 comparable companies and a defensible selection, with documentation of why each peer was chosen. Any premium or discount must be justified with specific factors, and data must be properly sourced with dates noted. One item is marked "MANDATORY": a statistical summary giving the max, 75th percentile, median, 25th percentile and min.